**`client.organization.service_accounts.workspaces.remove(service_account_id, workspace_id)` fails in Python. Why? `list` and `add` take the service account ID first.**

In the Anthropic Python SDK, `remove` doesn't follow the argument order of its siblings. Its signature is `remove(workspace_id, *, service_account_id)`. The workspace ID is the positional argument, and the bare `*` makes `service_account_id` keyword-only, so Python rejects two positional IDs. Write it like this:

```python
# client is an Anthropic Python SDK client
result = client.organization.service_accounts.workspaces.remove(
    workspace_id,
    service_account_id=service_account_id,
)
```

The call removes that workspace from the service account by sending DELETE /v1/organizations/service_accounts/{service_account_id}/workspaces/{workspace_id}. What comes back is a `WorkspaceRemoveResponse`, not the `ServiceAccountWorkspaceMember` that `add` returns.